Step 1 of the `/semester-handoff` workflow, in Anthropic's legal-clinic plugin, identifies cases and their owners. It pulls all active cases from intake records, the case_ids in `deadlines.yaml` and the client-comms folders. It then maps each outgoing student owner to an incoming owner, and marks an unknown incoming owner as "TBD — professor to assign". If the clinic keeps no central active-case list, the skill instructs Claude to ask for a list of active cases: "Ask for it. Don't guess."